**The IAM grant is in place and the cloud API still refuses Claude**

You confirmed that the connected role or identity is permitted to perform the action, but AWS or Google keeps answering Claude with 403. The grant isn't the only thing that decides the outcome. A service control policy, permissions boundary, or bucket policy in AWS can deny the action. The role's sessions may have been revoked, which blocks calls until Claude's next sign-in. The request may also have carried no token. These are the remaining causes to check for a Claude Tag federated connection that gets a 403.